Writing `https://example.com` or `*.example.com` in place of a plain hostname breaks the rules for `web_search` and `web_fetch` domain lists in Claude Managed Agents. Creating or updating an agent with such a list fails, as does creating or updating a session with `tools` that contain it. To find the bad entry, read the list name and the index, counted from zero, in the message (for example `allowed_domains.0: IP addresses are not supported...`). The response is a 400 `invalid_request_error`.